A reviewer who meets `(new Base64ImageSource())->withData('U3RhaW5sZXNzIHJvY2tz')` in Claude API code is looking at a builder, a form that the Anthropic PHP SDK does provide for value objects. It is valid but not the preferred style. The recommendation is to pass values as named parameters to a static method, as in `Base64ImageSource::with(data: 'U3RhaW5sZXNzIHJvY2tz', ...)`, with the dots marking any remaining arguments. That method is the static `with` constructor.